**Forwarding a fetched map tile as a user message**

An agent's tool downloads a map tile, and the harness posts it as an ordinary user turn. That image is now stuck: nothing server-side in the Claude API prunes it, and taking it out in the client is an edit that loses subsequent reasoning on models with preserved thinking (Claude Fable 5.2 and Claude Mythos 5.2, among others). Had the tile come back as part of the download tool's own output, server-side context editing could have cleared it later with other old tool results. Generated or fetched images therefore belong inside the `tool_result`.